`BetaSkill`, `BetaSkillVersion`, `BetaDeletedSkill`, and `BetaDeletedSkillVersion` are the type names that `client.beta.skills` returns in Claude SDK releases that no longer send the `skills-2025-10-02` header, for example Python SDK 1.2.0 and later. The underlying Skills API shapes match those of `client.skills`. PHP (0.45.0 and later, through `$client->beta->skills`) names two of them differently: `SkillVersion` stands in for `BetaSkillVersion`, and `DeletedSkillVersion` stands in for `BetaDeletedSkillVersion`.